**Turning on Allow sign-in from Claude Code in terminals and IDEs**

**Allow sign-in from Claude Code in terminals and IDEs** is the Enterprise Admin Console switch that lets developers sign in to the organization from Claude Code. To enable it for everyone, go to **Organization settings > Products > Claude Code**, turn it on, and click **Save changes**. Starting with a pilot group is recommended. If the organization has a parent organization, open the group's policy under **Organization settings > People > Permission policies**, turn on the switch in the **Claude Code** section, and save. Sign-in flows set to `broker` can require a different step.